**Q: Why does the morning plant pulse in claude-for-manufacturing need its own stored history? Couldn't it just look at yesterday's report?**

That is what it used to try. The morning plant pulse in the claude-for-manufacturing plugin once compared against "the prior report," but that was a page it had no way to read back. A scheduled run starts in a fresh session and remembers nothing of earlier runs.

The pulse day record supplies the missing history. It is kept in the dashboard's own database, with one row per site per production day. The run that computed a day's figures writes that row, and every later run reads the rows to draw the trend.